Whenever Aiko's Java housekeeping job removes something from her company's Claude Platform account, it logs the identifier that comes back. One helper reads the same generic `id` field for every kind of resource, and she learns that this field is deprecated.

The Anthropic Java SDK moved delete responses to resource-named ID fields in stages, deprecating `id` each time. Version 3.22.0 (2026-12-14) added `skill_id`, `message_batch_id`, `telemetry_destination_id` and similar fields. Version 3.25.0 (2026-12-18) covered Claude Tag delete responses, and 3.26.0 (2026-12-21) covered more delete responses.

Aiko switches each call to the named field, for example `skill_id` after deleting a skill and `message_batch_id` after deleting a message batch. Telemetry destinations are the furthest along: as of 3.23.0 (2026-12-16), the API's response to a delete has `telemetry_destination_id` instead of `id`.